**Finding the output of a plugin eval run**

After testing a Claude Code plugin with `claude plugin eval`, you will want the machine-readable scores and the browsable report. Look under the plugin if you gave a path as the target, as in `claude plugin eval .`, or under the directory you ran the command from if you gave a plugin's name. Either way, the files `aggregate-result.json` and `report.html` sit in a timestamped folder, `results/<timestamp>/`, within the eval directory. Any run containing one case or more writes this folder.